**Q: A colleague told me that once Chamelio is connected, Claude can sign off on contracts and clean out old ones for us. True?**

That is mistaken. According to Chamelio's listing on the Claude marketplace, the Chamelio connector "never approves, signs, edits or deletes contracts." What Claude can do through it is search and read contracts, show the status of legal tasks, start a workflow run after confirming the values with the user, get download links for signed documents from completed workflows, and delegate questions to Chamelio's AI legal agent. The listing also states whose identity these actions use: every tool in the connector runs as the signed-in Chamelio user.